**How Claude for Manufacturing stores what it knows about a plant**

Claude for Manufacturing is a plugin in the anthropics/claude-plugins-official repository. Its `onboarding` skill records a plant's configuration in a config profile, and the reference file `config-profile.md` is the contract for that profile. Every other skill finds what it needs by matching headings, so a plant cannot edit the headings or the field names.

The profile is made of two artifacts. The first is the `## Plant context` block, a Markdown file stored at `profile_path`, which `plant_setup.py find` locates. It is kept on a private page titled `Plant setup: <company>`, and every skill reads it at run time. The second is the `## Plant rates` block, a Markdown file stored at `rates_path` and kept on a private page titled `Plant rates: <company>`. Its readers are the skills that price, following `shared/secret-config.md`.

Each artifact therefore exists as a file and as a page, and the file is the authoritative one. A page carries its file byte for byte and adds a readable view. That view is rebuilt by `plant_setup.py render` and is never edited by hand.

Rate values are handled under a strict rule. The setup file never holds one, and `render` refuses a setup file that does. The setup file's `### Commercial rates` lines record only the state of each rate. The readable view on the rates page follows the same pattern, showing each rate's state and never the number.